**I've been poking around the Anthropic Terraform provider and noticed `slack_grid_channel` under `sources.instructions` and `sources.model` on the Claude Tag Slack workspace resource. It's nested a level deeper than the others. What does it hold?**

On `anthropic_beta_claude_tag_slack_workspace`, `slack_grid_channel` has one read-only attribute, `slack`, which groups Slack's own identifiers for the channel under another workspace. Two read-only strings sit inside it:

- `channel_id` is Slack's identifier for the channel. It starts with `C` or `G`, and the documentation's example is `C0456EFGH`.
- `workspace_id` is Slack's identifier for the workspace the channel is in. It starts with `T`, with `T0123ABCD` as the documented example.

For the model setting, the paths are:

```text
sources.model.slack_grid_channel.slack.channel_id
sources.model.slack_grid_channel.slack.workspace_id
```